`persistSession: false` gained a cleanup step in version 0.3.354 of the Claude Agent SDK for TypeScript. That release changed it to remove a background task's `output_file` when the Claude Code process exits normally. An app that sets `persistSession: false` and needs what a background task wrote must read the `output_file` before the session ends, because the file is gone after a normal exit.